**Q: If I upload survey results and have the code execution tool plot them, can I later pull both the chart and my original data back down?**

The chart, yes. The original data, no. The Claude Files API is particularly useful alongside the code execution tool: you upload inputs such as datasets and documents, and you download outputs such as charts. Downloading is limited to files created by skills or by the code execution tool. A file that you uploaded yourself has `downloadable` set to `false` and can't be downloaded, so keep your own copy of the survey results. To hand the uploaded data to the code execution tool in a Messages request, refer to its `file_id` in a `container_upload` block.